Leila is building her own agent for a property-management firm. It is hosted in the cloud on the Claude Platform, and she wants it to wake up and do its work at set times. She has read that Claude Code can run jobs on a timer and asks whether that feature is the one to use.

Claude Code routines, which Anthropic introduced in research preview on April 14, 2026, are for automating Claude Code: a prompt, repo and connectors are configured once and then run on a schedule, from an API call or in response to an event. Leila is building a cloud-hosted agent on the Claude Platform, which is a different case. For developers in her position, Anthropic points to scheduled deployments in Claude Managed Agents, which give their own agents the same run-on-a-schedule behavior that routines give Claude Code.